The signaling WebSocket is the first of two connections a Zoom RTMS (Real-Time Media Streams) bot makes in the flow from the partner-built Zoom plugin's RTMS bot guide, in Anthropic's knowledge-work-plugins repository. To connect, the bot generates an HMAC-SHA256 signature, sends a handshake message and receives session confirmation. It then opens the media WebSocket, where it subscribes to audio, video, transcription, share and chat, and sends keep-alive pings.